A company that wants administrative API access on Claude Platform should check which kind of organization it holds. With a Claude Console organization, access is possible through that organization, including the credentials that Console organizations send to the beta Usage and Cost Analytics API. An organization on the claude.ai Team plan is excluded. The interface that this rule governs is the Admin API.